`docker/` and `docker-memory/` are two self-hosted sandbox demos for Managed Agents in anthropics/claude-quickstarts, and they differ in what runs inside each session's container. In `docker/`, the container runs `ant beta:worker run` and holds the environment key. In `docker-memory/`, the container runs the Python SDK's `EnvironmentWorker`, in the file `worker.py`, and holds only a per-session token. That second demo also mounts the session's memory store at `/mnt/memory/<slug>` and syncs it back.